`Cannot read properties of null` fills the logs of a fitness-coaching service, and only on turns where the agent delivered a workout plan without trouble. The agent runs on Claude Managed Agents, and the TypeScript handler for the `session.status_idle` event reads `event.stop_details.type` directly.

The `null` is expected. In Claude Managed Agents, `stop_details` is `null` on every turn that wasn't refused, so a successful plan always produces it. A refusal is a safety classifier declining the request, which ends the turn and idles the session. The handler needs a null-safe read:

```typescript
const refused =
  event.stop_reason?.type === "refusal" ||
  event.stop_details?.type === "refusal";
```

The first comparison has to stay. A turn counts as refused when `stop_reason.type` or `stop_details.type` is `refusal`, and either can be the only sign, so looking at `stop_details` alone is not enough to call a turn successful.